A scheduled task in Claude Desktop that transfers no files to or from a managed MCP server may be waiting for a person's approval. The release of 2026-12-22, v19.56994.1, held such transfers until a user approved them. It also made Claude ask one time for each server ahead of the first file sent, and again ahead of the first file saved. The change applied to the two managed settings for these transfers, `mcpFileUploadsEnabled` and `mcpFileDownloadsEnabled`.